Herogen, Delivery Hero's autonomous software delivery agent built on Claude Opus 4.5 as its primary coding model, achieved an 85% success rate on assigned tickets, as reported in the Claude customer case study on the company. Most of those tickets required zero to one developer interactions. Herogen receives its tasks through Jira and returns its work as pull requests, which are proposed code changes for review.